A cruise line's nightly sync of Claude Enterprise security results sleeps a fixed ten seconds after any failure, and on busy nights it fails again and again. The Compliance API's Security posture endpoint calls for two different waiting strategies.

Wait for `retry-after` in these cases:

- **429 `rate_limit_error`**: `error.message` says whether the shared Compliance API rate limit or this endpoint's lower limit is used up.
- **503 `overloaded_error`** with `error.details.error_code` of `posture_evaluation_failed`: the result could not be produced. Retry after the wait, and if it recurs for one organization on later runs, contact Anthropic support once.

Use exponential backoff for a 503 that has no `error_code` and for a 504 `timeout_error`, since both are temporary failures. The sync therefore has to read `error.details.error_code` on every 503 before choosing how to wait.